For weeks, Claude refused to delete email at Yuki's biotech company, as she had configured. Then a second administrator switched off an unrelated feature in Claude's admin settings, and a scientist reported that Claude had deleted a message on request.

The cause is how Claude for Outlook picks its list of disabled features. Yuki had put `disabled_features=mail.delete` in the add-in's manifest. If an administrator turns off any feature in the Enterprise Admin Console, the console's list replaces the manifest's list. `mail.delete` can't be set in the console, so Claude can then delete mail for members who sign in to the organization.

Yuki cannot restore the block by adding `mail.delete` in the console. Before relying on the manifest setting, she checks whether any feature is turned off in the Enterprise Admin Console, and she tests by asking Claude to delete a test email.